**Level 3 evaluation output files**

The Level 3 evaluation in the July 2024 Claude Cookbook guide on Retrieval Augmented Generation (RAG) measures the pipeline that combines summary indexing with re-ranking by Claude. When it completes, it reports its results as saved to three files:

- `evaluation_results_level_three.json`
- `evaluation_results_detailed_level_three.csv`
- `evaluation_results_level_three.png`

The CSV is the one that holds the detailed results, and the other two are a JSON file and a PNG image.